Zero data retention (ZDR) rollout to your customers ("end customers") on Claude Platform follows a fixed order. When access is on, mark eligible end customers on their user profiles, and then move their traffic to the workspace with ZDR. Don't tell end customers that ZDR applies until four things are true: access is on, you've recorded that they're eligible, you've marked them, and you've moved their traffic.